Choosing how hard a model works, how fast it runs and which geo serves inference happens in one place when you define an agent in the Claude Managed Agents beta. If defaults are fine, the short string `"claude-opus-5-6"` is enough, and the create response supplies defaults for model settings you left out. To control those settings, switch the agent's `model` field to its object form, for example `{"id": "claude-opus-5-6", "speed": "standard", "effort": "high", "inference_geo": "global"}`.